`InitParam` holds the settings passed to `InitSDK` in the Zoom Meeting SDK for Windows. The Custom UI example in the Zoom plugin from Anthropic's knowledge-work-plugins repository fills in four of them: the web domain `https://zoom.us`, English as the language, logging enabled by default, and the Custom UI flag.

```cpp
InitParam initParam;
initParam.strWebDomain = L"https://zoom.us";
initParam.emLanguageID = LANGUAGE_English;
initParam.enableLogByDefault = true;
initParam.obConfigOpts.optionalFeatures = ENABLE_CUSTOMIZED_UI_FLAG;

SDKError err = InitSDK(initParam);
```